A 401 partway through a terminal session against the Workload Identity Federation endpoints of the Claude Admin API calls for a two-stage recovery. First rerun only the `export` line below. If that does not clear the errors, sign in again with the same `ant auth login` command as before and then export. For a sign-in that used `--admin`, the full pair is:

```bash
ant auth login --profile admin --admin
export ANTHROPIC_AUTH_TOKEN=$(ant auth print-credentials \
  --profile admin --access-token)
```

The refresh is needed because an interactive `org:admin` token has a short lifetime.